`comp-sheet` is a skill in the Daloopa plugin for Claude that builds an Excel model for an industry. The Claude marketplace listing states its task as "Build an industry comp sheet Excel model with deep operational KPIs," where KPIs stands for key performance indicators. It is separate from the similarly named `comps` skill in the same plugin, which performs trading comparables analysis.